A museum audio-guide builder rewrote its HTTP layer, and now only the calls that state who pays are rejected, each with `400 invalid_request_error` and no error code. Ordinary calls still work.

Those calls carry `billing_policy`, the setting used by linked billing on the Claude API to say who pays for a request. Linked billing is in beta, and any request that sends `billing_policy` must include the beta header `user-profiles-billing-2026-10-01`. Requests without `billing_policy` don't need it, which explains why the rest kept working when the rewrite dropped the header. Adding it back fixes this cause.

If the 400 persists, the developer should inspect `billing_policy` itself. A missing or invalid field in it, such as a mistyped value where `bill_to: "user_profile"` was intended, produces the identical status and type and has to be corrected.